The Evaluation Report printed by the Claude Cookbook "Tool evaluation" notebook (Python, published September 10, 2025) begins with a Summary block that condenses a whole run into four metrics. Accuracy gives correct tasks over total tasks, with a percentage. Average Task Duration gives the mean seconds per task. Average Tool Calls per Task gives the mean number of calls, and Total Tool Calls gives their sum. The header template defines them:

```python
REPORT_HEADER = """
# Evaluation Report
 
## Summary
 
- **Accuracy**: {correct}/{total} ({accuracy:.1f}%)
- **Average Task Duration**: {average_duration_s:.2f}s
- **Average Tool Calls per Task**: {average_tool_calls:.2f}
- **Total Tool Calls**: {total_tool_calls}
 
---
"""
```